The Holiday 2026 usage promotion (December 21, 2026 to January 3, 2027) works by making Claude usage on eligible plans count half as much toward the five-hour and weekly limits. It does not reset those limits automatically when it starts. Usage already consumed stays on the usage bar, which fills half as fast from that point. A user who is at a limit waits for it to reset as usual. Verified Ultra accounts have no five-hour limit, so for them the offer applies to the weekly limit.